Product listings for an online plant nursery come back from Claude as structured records, because each request sets `output_config.format`. When a request is refused partway, the developer attaches the half-written record as an assistant message, adds the refusal's token, and sends it to a fallback model. The Claude API returns a 400:

```text
fallback_credit_token: the appended-assistant retry form is not available for requests with output_format set; resend the original request body (without the appended assistant message) to redeem this token.
```

The token belongs to fallback credit (beta, `fallback-credit-2026-07-01`), which credits a retry for what the first model read from its cache. A request with an output format can't redeem it by continuing the partial response. Remove the assistant message and resend the original body with the token. If server tools also ran before the refusal, neither form redeems, and the token has to be discarded.